**The replacement that reads only one publisher**

A publishing group runs a reporting job across several imprints, each with its own organization under one parent organization. A developer made a fresh key in claude.ai to replace the job's old one, and now only one imprint's data comes back.

An Admin API key (a credential for managing and reporting on an organization) created in claude.ai covers that organization only. To replace a key that also reads other organizations, create the new one under Centralized Management. The parent organization must be enrolled in Centralized Management and include a Claude Enterprise organization. The key is created on the API keys page of admin.claude.com (https://admin.claude.com/api-keys), under **Identity and access**.

If the group doesn't meet both conditions, it creates a key in each organization. Existing cross-organization keys from claude.ai or the Claude Console keep their access, so the old key can stay until the job succeeds without it.